An unchanged modification time on a Claude API user profile does not prove that Anthropic's reported statuses stayed the same. Granting or withdrawing an approval normally refreshes the timestamp shortly afterward, but other status changes may leave it as it was. To detect them, read the status field directly, such as `programs.cyber.status` for the Cyber Verification Program. The timestamp, given in RFC 3339 format and recording when the profile was last modified, is the `updated_at` field.